**Q: Team plan, I'm the org owner. Where does the ZIP for instrument-data-to-allotrope go so that it's added for the organization?**

Upload it in your organization's skills and plugins in Claude.ai. The steps for an Organization Owner are the same on Team and Enterprise plans:

1. Download the ZIP file for `instrument-data-to-allotrope`, the skill that standardizes lab instrument files.
2. In Organization settings, search for "Skills", click the first result, and check that the skills and code execution switches are both on.
3. Open your organization's skills and plugins.
4. Select the add button at the top.
5. Upload the skill's ZIP file.

The file that you upload is the ZIP itself.